A systems administrator at a publishing house has registered her Entra apps and has a gateway that validates Entra tokens. What she needs now is the exact command that produces the add-in file for Word, Excel and PowerPoint so that staff sign in to the gateway with their Microsoft identity.

The `claude-for-msft-365-install` plugin builds the Claude Office add-in manifest with `build-manifest.mjs`. The `office` argument covers Excel, Word and PowerPoint:

```bash
node "${CLAUDE_PLUGIN_ROOT}/scripts/build-manifest.mjs" office manifest.xml \
  gateway_url=https://llm-gateway.your-org.example \
  entra_sso=1 \
  graph_client_id=<client-app-guid> \
  entra_scope=api://<resource-app-guid>/access_as_user \
  gateway_auth_source=entra
```

She replaces the example URL with her own gateway's address. `graph_client_id` takes the client app's GUID, while `entra_scope` names the resource app's GUID and its `access_as_user` scope. The last key, `gateway_auth_source=entra`, tells the add-in to send that Entra access token to the gateway as its credential.